The Slack plugin for Claude Code, found in Anthropic's `knowledge-work-plugins` repository, defines five slash commands, which are instructions typed with a leading `/`. All five share the `/slack:` prefix:

```
/slack:summarize-channel <channel-name>
/slack:find-discussions <topic>
/slack:draft-announcement <topic>
/slack:standup
/slack:channel-digest <channel1, channel2, ...>
```

In order, they summarize one channel, find discussions on a topic, draft an announcement, generate a standup update and produce a digest across several channels.